**The newest EFS eligibility list version comes back 404 or empty**

*We're supposed to match our customers against Anthropic's eligibility list. Asking for the newest version gives me a 404, and a colleague got a response with nothing in `data`. What should we check?*

Both symptoms have the same checklist. Start with the credential, which must not come from your internal organization. Then confirm two things about your organization: it is approved to offer Enterprise Frontier Safeguards (EFS), and it has accepted the EFS terms. The download needs both, so approval without accepted terms isn't enough.

If those checks pass and you still get the 404 error or an empty `data` list, ask your Anthropic account team. One exception applies: a platform whose customers apply to Anthropic directly doesn't get the list, and its 404 error is expected.